A script that reads Claude Code's plugin inventory can rely on four keys in each entry: `id`, `version`, `scope`, and the boolean `enabled`, which reflects your merged settings. Any other key may be missing, because the rest are included only where they apply. The entries arrive as an array, and each element represents one installation. That array is the output of `claude plugin list` with the `--json` flag.

```bash
claude plugin list --json
```